When estimating what an uploaded document will cost on Claude Platform, look at the messages that include it. Content drawn into a Messages API request through a `file_id` is counted and billed as input tokens. The housekeeping around the document is free: putting it into storage, listing what is stored and deleting it are all no-cost operations of the Files API.